An engineer has a handy script that a former classmate wrote and wants to know how it could be passed along to Anthropic's claude-code-playground GitHub project, given that she did not write it herself.

Section 7, Third-Party Work, of the project's Individual Contributor License Agreement v2.2 covers this case. Contributors represent under section 5 that each Contribution is their own original creation, so someone else's work takes a different route. It may be submitted to Anthropic, PBC separately from any Contribution. The submitter identifies the complete details of its source and of any license or other restriction of which they are personally aware. Such restrictions include, but are not limited to, related patents, trademarks, and license agreements. The work is also conspicuously marked as submitted on behalf of a named third party.

She should also know that the repository's README says outside contributions are not being accepted yet.